**Q: We're a small team on a Vue app with nobody free to design a video interface, and we only need ordinary things like chat and screen sharing. I assume Zoom's Video SDK UI Toolkit is meant for cases like ours?**

Yes, that situation matches several of the cases that the partner-built Zoom plugin for Claude lists in its pre-built video UI guide. The guide recommends the UI Toolkit, Zoom's set of ready-made video components, when a team:

- needs video conferencing fast, in "hours, not weeks"
- wants Zoom-like UI consistency
- lacks the resources to build a custom video UI
- needs standard features: chat, share, participants and settings
- wants a framework-agnostic solution for React, Vue, Angular or vanilla JS

Vue is named among the frameworks, and chat and sharing are among the standard features.